Suppose a Model Context Protocol (MCP) client wants to know two things from a server: when the tool list changes, and when `file:///project/config.json` is updated. Under specification version 2026-07-28, one message covers both. The client enables `toolsListChanged`, lists the URI under `resourceSubscriptions`, identifies itself and the protocol version in `_meta`, and sends the whole as a `subscriptions/listen` request:

```json
{"jsonrpc": "2.0", "id": 1, "method": "subscriptions/listen",
 "params": {
   "_meta": {
     "io.modelcontextprotocol/protocolVersion": "2026-07-28",
     "io.modelcontextprotocol/clientInfo": {"name": "ExampleClient", "version": "1.0.0"},
     "io.modelcontextprotocol/clientCapabilities": {}
   },
   "notifications": {
     "toolsListChanged": true,
     "resourceSubscriptions": ["file:///project/config.json"]
   }
 }}
```